The founder of a small robotics startup reads her engineer's employment contract and finds the sentence "Employee agrees to assign all inventions to the Company." She asks her lawyer whether that wording means the company already owns them.

According to the `ip-clause-review` skill, part of the `ip-legal` plugin in Anthropic's claude-for-legal repository, that wording falls short. The skill treats a bare "agrees to assign" as a promise to assign, not an assignment, and warns that it can require a second document to perfect. What it looks for is present-tense language such as "hereby assigns" or "hereby irrevocably assigns and agrees to assign".

If her lawyer runs `/ip-legal:ip-clause-review` on the contract, the skill directs Claude to flag weak assignment language at the top of the memo, with a 🔴 or 🟠 severity and specific replacement wording for the lawyer to review.